**Worked example: a team using Claude beyond the local terminal**

Suppose a small team uses Claude Code cloud sessions, a self-hosted runner and Claude Tag in Slack. Here is where the changes listed under Claude Code 2.1.311 and 2.1.312 meet its work.

A developer opens cloud environment settings to edit a setup script. The box is now a Bash editor with colors, line numbers and a Copy button, listed under 2.1.312. She then creates a routine that runs in the cloud, and the model picker offers an effort level. The same choice appears when she edits the routine later.

A long cloud session has been compacted, meaning earlier messages were replaced by a summary. She brings it to her machine:

```bash
claude --teleport
```

Since 2.1.311, this command and `/teleport` warn when such a session loads from its last compaction, so she knows the summarized messages aren't in her local copy. When she later runs `claude purge`, it tells her that it deletes data only on this computer, not anything stored by Anthropic.

A colleague manages the runner, where a session has gone idle but left processes running. He uses the `self-hosted-runner` options `--hold-idle-file` and `--max-hold-min`, added in 2.1.311, to keep the session while the host reports those processes.

The team's admin wants to know which skills attached to Claude Tag are used. The Skills view in Claude Tag analytics, listed in the 2.1.311 changelog, shows how often Claude runs each attached skill in Slack channels and which go unused. Admin settings carry Usage links.